Logging each evaluation cycle of an outcome in Claude Managed Agents (beta) takes a single event. It supplies `result` and `explanation`, the `iteration` number, and a `usage` object with `input_tokens`, `output_tokens`, `cache_creation_input_tokens` and `cache_read_input_tokens`. It also holds `id`, `outcome_id`, `outcome_evaluation_start_id` and `processed_at`. A logger should not assume that grading ran to completion, because the event is emitted both when the grader finishes one iteration and when the session is interrupted during an active outcome. The event is `span.outcome_evaluation_end`.